Downloading the agreement is more dependable than waiting for an email for some Claude Platform on AWS organizations that accept Anthropic's Business Associate Agreement (BAA). After acceptance, the BAA can be downloaded from the Claude Console's **HIPAA compliance** card. The organizations that should do so are those for which Anthropic might not email the acceptance record, and a single workspace is enough to put an organization in that group if the workspace has a customer-managed encryption key.